**`destination_id` and `workspace_id` path parameters**

`destination_id` and `workspace_id` are the two path parameters of the Claude API's Add a Telemetry Destination Workspace endpoint, and both are strings. The first is the ID of the telemetry destination, in the form `tdst_...`. The second is the ID of the workspace to add, in the form `wrkspc_...`. The endpoint also accepts an `anthropic-version` header, which is an optional string.

```
POST /v1/organizations/telemetry_destinations/{destination_id}/workspaces/{workspace_id}
```